**The Gusto plugin for Claude: an overview**

Gusto is one of the plugins listed in the Claude marketplace on claude.com. Its listing carries the one-line description "Query and analyze your Gusto data" and an "Add to Claude" button. The plugin connects Claude to a user's Gusto account, and its stated purpose is to let that user query and analyze their payroll and people data.

The listing describes three kinds of analytical work. A user can ask questions in natural language, build custom reports, and create charts to uncover trends and insights. According to the listing, this involves "no exports or tool-switching required."

Running payroll is described separately from analysis, and it comes with a condition. The listing's wording is "Eligible customers can also run payroll in Claude." The ability to run payroll through the plugin is therefore limited to eligible customers and is not offered to every Gusto user who connects an account.

The plugin's tools are the named operations that it makes available to Claude, and they reach beyond payroll records. Two of them concern the research and development (R&D) tax credit. One is `check_rd_credit_qualification`, whose name refers to qualifying for the credit, and the other is `calculate_rd_tax_credit`, whose name refers to calculating it.